**All tokens from one provider refused during an HTTPS move**

A self-hosted Claude Managed Agents server rejects every token from an identity provider whose stated issuer doesn't match the server's configured address. The mismatch appears if you switch only one side to HTTPS while preparing an upgrade from 0.17.0 or earlier. Make both edits simultaneously: the `iss` claim at the provider, and `issuer_url` on the release that's currently running. The final step is copying that HTTPS `issuer_url` value into the settings of the new release.